**Q: Been staring at our logs all morning. Some Claude API calls from Python hit a 500 or a dropped connection, pause, and then succeed, and nobody on the team wrote code for that. What's doing it?**

The Anthropic Python SDK is doing it. The `anthropic` package automatically retries a request after these failures:

- connection errors
- HTTP 408
- HTTP 409
- HTTP 429
- any HTTP status of 500 or above

The pause you noticed is exponential backoff, meaning that the wait between attempts grows with each retry. Both of your cases, the 500 and the dropped connection, are on the list. The number of retries comes from the `max_retries` setting, which defaults to 2.